**Q: In my usability notes I wrote "The button placement is confusing" and filed it as an observation. That's what it is, isn't it?**

Not according to the research-synthesis skill in Anthropic's Design plugin, which uses that exact sentence as its example of an interpretation. The matching observation in the skill is "5 of 8 users clicked the wrong button". That statement reports what participants did, whereas "The button placement is confusing" is a reading of their behavior, and the skill advises keeping the two separate. A second example in the skill illustrates its tip to quantify where possible: "Most users" is vague, while "7 of 10 users" is specific.